**Q: As incident lead, I keep getting pulled away to brief latecomers and stakeholders. Can claude-tag-oncall take that over?**

That is the job of the sitrep, a short situation report posted by the plugin's `incident-sitrep` skill while an incident is live. The claude-tag-oncall README suggests asking for one with "@Claude sitrep" during a real incident whenever someone joins late or a stakeholder asks where things stand. It also suggests letting the skill keep the cadence, with wording such as "every hour until resolved", so that the person running the incident doesn't have to. A complete request in the incident channel could read "@Claude post a sitrep every hour until this is resolved".